**Q: A row says `"amount": "50000"` with `"currency": "USD"` and `"period": "daily"`. Is that really a $50,000 daily limit? And why the quotes?**

It is $500. In List Effective Spend Limits responses from the Claude API (`GET /v1/organizations/spend_limits/effective`, Claude Enterprise organizations only), money is expressed in the minor unit of `currency`, which is cents for USD, and the values are strings, not JSON numbers.

```json
{
  "amount": "50000",
  "currency": "USD",
  "period": "daily",
  "period_to_date_spend": "12050.5"
}
```

In this excerpt of a row, the spend is 12,050.5 cents. `amount` is an integer string (or `null`), whereas `period_to_date_spend` may carry up to three decimal places because metered usage is not rounded to whole cents. It reads `"0"` when the spend reading is temporarily unavailable.